# Anatomy of the Claude Desktop configuration document

A GET request to the Admin API endpoint `https://api.anthropic.com/v1/organizations/desktop_config` returns the configuration of a Claude Desktop deployment as one JSON object. Its fields fall into two kinds: those that carry settings and those that describe the stored state.

## Settings

`config` holds the organization-wide configuration in the nested v2 bootstrap format, with header values replaced by a placeholder. `status` is either `active` or `disabled`.

`group_settings` is an object with an `entries` list. Each entry is one per-group permission policy, made of a `group_id` and that group's own `config`. Position in the list is rank, and the highest-ranked policy comes first. The server accepts a `group_id` that doesn't match any existing group. Such an entry affects no one until a group with that ID exists.

An entry may also carry an optional field named `adds`. Without it, a `plugins.marketplaces` list in the entry's `config` takes the place of the organization-wide list for that group. With `adds` set to `["plugins.marketplaces"]`, the group receives the marketplaces of both lists.

## Stored state

Three fields describe what the server has stored:

- `version` is an integer that grows with each change.
- `checksum` is a digest of `config` and `group_settings` in the form they were returned.
- `updated_at` records when the last change happened.

`version` is the field to compare when you want to know whether anything changed. The checksum's digest does not cover `status`, so a switch from `active` to `disabled` is outside what it measures, while `version` counts every change.